**Surely a stale thinking block only fails once and then the chat recovers? Our Sonnet 5.5 logs show the same failure on turn after turn.**

Your logs show the expected behavior. Sonnet 5.5 has preserved thinking, the Claude API check that matches each `thinking` block's `signature` against everything that preceded the block. Because a signature covers all earlier messages, a single edit reaches every thinking block positioned after it. Change turn 3 and the blocks from later turns are all invalid.

The check also runs against whatever you send each time. As long as later requests keep replaying a stale block, that block fails again in each of them. A long run of failures in one conversation can therefore come from one edit, so look for the turn where the break first appeared.